Say a `get_weather` call reaches your code through the Claude API with no `location` in its `input`, although the tool requires one. Telling Claude exactly which parameter is absent lets it repeat the call with that information supplied. Limit the retries that your loop allows, since the repeat arrives as a new `tool_use` block. The reply that names the gap is a `tool_result` block marked as an error:

```json
{
  "type": "tool_result",
  "tool_use_id": "toolu_01A09q90qw90lq917835lq9",
  "content": "Error: Missing required 'location' parameter",
  "is_error": true
}
```